**Q: We have a few hundred Plugins to pin in one batch while another job is uploading and deleting. Does each endpoint get its own rate budget?**

They share one. Update Plugin (`POST /v1/organizations/plugins/{plugin_id}`) in the Claude Enterprise Plugins API is limited to 60 requests per minute per organization, and every Plugins API request that creates, changes, or deletes something draws on those same 60. Your pinning batch and the other job therefore compete. If the other job makes 20 such requests in a minute, 40 remain for Update Plugin calls. Since the limit is counted per organization, pace both jobs together.